report.md is the fictional sample report that the retrieval-augmented generation (RAG) implementation lesson searches in the Claude Academy course "Building with the Claude API". It is offered as a download named report.zip at the end of the lesson. A learner unzips the archive and puts report.md in the same folder as their code. The notebooks for the course aren't available on Claude Academy.